List Mode, the procedure in the Common Room plugin's prospect skill for qualifying a list of emails, LinkedIn URLs or domains supplied by a seller, has six steps. Claude is told to read the list, then split known records from new ones. The third step looks up the new ones in Common Room's Prospector, and the fourth scores fit. Step five presents the results, and step six saves the rows that the seller approved.